On Friday afternoon, a developer at a pet-adoption platform plans to remove the credential behind a Claude activity report and install its replacement on Monday. She expects the old one to keep working over the weekend. A teammate suggests leaving it alone until it lapses.

Neither expectation holds for Claude's Compliance API. Deleting a Compliance Access Key (the claude.ai key type) or a Console Admin API key (the Claude Console type) takes effect on the next request, and there is no grace period. The report would lose access on its first call after the deletion. Waiting doesn't help with a Compliance Access Key either, because these keys do not expire on their own.

She should create the replacement with the same scopes, switch the report to it, verify that it succeeds, and only then delete the old key.